AI Fluency for Scientists (beta) on Claude Academy gives two instructions for using analysis code that Claude wrote when the real data is sensitive. Run the code outside Claude. Then, before pasting any error messages or results back into the Claude chat, check them for patient data or other restricted data.